Drafting a form, a template or another legal document is not research, and neither is a command to carry out a task such as emailing the user about a case. A general legal definition that needs no current authority is a third request that should not be sent to Westlaw Deep Research through Claude. The CoCounsel Legal plugin's README names all three among the cases where the plugin is not to be used.